Sofia deploys to several environments and doesn't want a separate command for each one. She wants a single Claude Code command that looks at the repository first and adjusts what it does.

Conditional workflow branching is the name for this in `advanced-workflows.md`, a reference of the plugin-dev plugin's command-development skill: a slash command adapts based on conditions. The example deploy command takes the environment as its argument and allows git, npm and Read:

```markdown
---
description: Smart deployment workflow
argument-hint: [environment]
allowed-tools: Bash(git:*), Bash(npm:*), Read
---

# Deploy to $1

## Pre-flight Checks

Branch: !`git branch --show-current`
Status: !`git status --short`
```

It also runs !`npm test` among its checks. From the results and the environment it states a workflow decision, and conditional steps follow. At the end it asks "Ready to deploy? (yes/no)", so Sofia confirms the deployment herself.